# Questions about three `skip` settings in Claude Code

Claude Code has three settings whose names start with `skip` and whose purposes and scopes differ. A key's scope is the set of settings files that can hold it.

**Can I get rid of the confirmation before bypassPermissions mode?**
Yes. `skipDangerousModePermissionPrompt` skips the confirmation dialog that Claude Code shows before that mode.

**Can I commit that choice for everyone who clones the repository?**
No. The key goes in user settings (`~/.claude/settings.json`), local settings (`.claude/settings.local.json`) or managed settings deployed by your organization. The project file, `.claude/settings.json`, is the one settings file left out.

**My user settings contain `skipAutoPermissionPrompt`. Is it still doing anything?**
Not if you run Claude Code v2.1.353 or later, where the key has no effect. Its scope is user or managed settings.

**Are those two keys interchangeable?**
They are separate permission settings. The one that affects the bypassPermissions dialog is `skipDangerousModePermissionPrompt`, and it is also the only one of the pair that local settings accept.

**What does `skipWebFetchPreflight` skip?**
It skips the WebFetch hostname check, and it is meant for cases where Anthropic is unreachable. It is a privacy and telemetry setting, not a permission setting.

**Where can that one go?**
Any of the four files will do: user, project, local or managed. Of the three keys discussed here, `skipWebFetchPreflight` is the only one that fits in `.claude/settings.json`.